A food-delivery company's engineer has a fresh token from an administrator, after learning that the Helm install linking Claude to dispatch tools used the wrong identifier. Her first thought is to overwrite the existing Kubernetes Secret.

The Claude Enterprise procedure for correcting an MCP tunnel ID puts a new connect token in a new Secret. She first records the old Secret's name, found in `tunnel.connectTokenSecret`. Then she runs this command and pastes the token at the prompt:

```bash
(
  printf 'Connect token: '; read -rs TOKEN; echo
  [ -n "$TOKEN" ] && printf %s "$TOKEN" |
    kubectl -n mcp-tunnel create secret generic "tunnel-connect-$(date +%Y%m%d%H%M)" \
      --from-file=connect-token=/dev/stdin
)
```

The Secret's name ends in a timestamp, and `kubectl` prints it. She sets `tunnel.connectTokenSecret` to that printed name. An install with another name uses it in place of `mcp-tunnel`. These steps are needed only when the install's existing connect token isn't on the correct tunnel's page.